**After `user.interrupt`, my loop breaks on the first `session.status_idle`. A colleague says that's not enough for Claude Managed Agents. Who's right?**

Your colleague. An idle event whose `stop_reason.type` is `'requires_action'` means the agent is waiting on a client-side event, such as a tool confirmation, so the session is not done. The pattern is send, then drain: keep consuming the stream and exit only on `session.status_terminated` or on an idle with a different stop reason. In TypeScript, with `stream` opened by `client.beta.sessions.events.stream(session.id)`:

```ts
await client.beta.sessions.events.send(session.id, {
  events: [{ type: 'user.interrupt' }],
})

for await (const event of stream) {
  if (event.type === 'session.status_terminated') break
  if (
    event.type === 'session.status_idle' &&
    event.stop_reason.type !== 'requires_action'
  ) break
}
```

Draining matters because the session runs on to a safe boundary before it goes idle.